# Review comments on proposed Claude Code sandbox changes

A teammate proposed three changes to get failing commands working under Claude Code's Bash sandboxing:

1. Add a pattern covering every test command to `sandbox.excludedCommands`, because `jest` hangs.
2. Add an `injectHosts` list holding only the STS host to the AWS access key ID's `sandbox.credentials.envVars` entry.
3. Do the same for a second access key ID, which managed settings mask.

**On change 1: please drop it.** A command matching a `sandbox.excludedCommands` pattern can run unsandboxed, reaching every file and host that the user can reach, so patterns there must stay narrow. This one is broad, and it isn't needed. The hang comes from `watchman`, which is incompatible with the sandbox. Run this instead:

```bash
jest --no-watchman
```

**On change 2: right idea, incomplete list.** For AWS STS and IAM, the sandbox signs only `GetCallerIdentity`, since other calls can return credentials it cannot mask. Putting the STS or IAM host from the sandbox network proxy's message into `injectHosts` is how the other calls get allowed. However, the list takes the place of the default, which covers every allowed host. Include the remaining hosts this key needs, for example `*.amazonaws.com`.

**On change 3: this goes to an admin.** Because managed settings mask that access key ID, an admin has to add the host. Please forward the host named in the proxy's message.